A fraud investigator searches the web for a state's Medicaid billing rules and keeps landing on national overview pages instead of the agency's own manuals. The state policy crawl in the fraud-detection skill of Anthropic's healthcare plugin (anthropics/healthcare) deals with this through a set query. Its instruction file, `state-policy/CRAWL.md`, tells Claude to run this web search, with the state's name filled in:

```
<state name> Medicaid provider manual policy guidelines billing site:.gov
```

The target is the state Medicaid agency's own provider-manual or policy-guidelines index, the page from which the policy documents are linked. A CMS.gov or KFF summary page is explicitly not the target, even when it appears in the results. Once the agency's index URL is found, the crawl opens it in Chrome.